Relatedness of an adverse event can be recorded in a simple related/not related form or on a graded scale, and protocols differ in which they use. Whichever approach a trial takes, the protocol must describe it, the detail should suit the study design, and all adverse events are assessed against the study intervention or study participation. This guidance belongs to the Relationship to Study Intervention subsection of the NIH/FDA protocol template in Anthropic's clinical-trial-protocol skill, found in the anthropics/healthcare repository.